**Q: A teammate and I fixed nearly identical failing tests with Claude Code, and my session used far more tokens than hers. How can the same job cost different amounts?**

The path a session takes sets its cost. Lydia Hallie's August 14, 2026 article on Claude Code sessions notes that coding tools used to be flat-fee or free, so a task had no price of its own. With agentic tools like Claude Code, it does. In her example, one session reads the test and the file it covers, makes the edit, and finishes in a handful of turns. Another greps around the repo and reads a dozen files on its way to the same two. The fix is identical, but the second session spends more tokens, and the model also has to think about ten files it didn't need.